Claude Models on Google Cloud (Anthropic managed), the offering that Anthropic operates for Google Cloud customers, delivers the full set of Claude API features. Anthropic's October 22, 2026 announcement says that new features and betas ship on this offering the same day they go live on the native Claude Platform. The same-day timing covers beta releases as well as new features.